`/macro-rates` builds a macro and rates dashboard. It is a command of the LSEG Financial Analytics Plugin, a partner-built plugin in Anthropic's anthropics/financial-services repository, and the dashboard it builds contains economic indicators, yield curves and swap spreads. The plugin's `macro-rates-monitor` skill provides domain knowledge on macro indicators, yield curve shapes, real rates and financial conditions.